# Decision guide: what happens when Claude API External Storage is deleted or activated

External Storage is a bucket in an organization's own cloud account, registered through the Claude API's beta Organization endpoints. The result of a delete or an activate call depends on the state that the storage is in. The current state can be read with `GET /v1/organizations/external_storage/{external_storage_id}`.

## Deleting

The call is `DELETE /v1/organizations/external_storage/{external_storage_id}`.

- **Is the storage pending configuration, available, or active but never attached?** If so, it is deleted at once, with one exception: immediate deletion does not happen when an Enterprise Frontier Safeguards workspace policy lists the storage.
- **Is it any other storage?** The response is a 400 that says what to do next.
- **Was the storage `draining` when the 400 came back?** That 400 does not always mean that nothing happened. It can mean that the delete started a removal, and such a removal can't be undone. Get the storage and read `status.removal_started`. When the value is true, send the delete again later to finish.

## Activating

The call is `POST /v1/organizations/external_storage/{external_storage_id}/activate`.

- **Is the storage pending?** Activation verifies it and makes it available.
- **Is it already available, active or draining?** It comes back unchanged, and no check is run.

Draining storage therefore responds quite differently to the two calls. An activate call leaves it exactly as it was, while a delete call can begin an irreversible removal even though the response is a 400.